A workspace's customer-managed key and an AWS organization policy are two causes of failure, besides IAM roles and the bucket's own KMS key, for a customer-owned Amazon S3 bucket in Enterprise Frontier Safeguards (EFS, in beta). The customer-managed key matters only if the workspace has one, and it has a separate procedure for when it stops working. For a policy that now keeps Anthropic out, add Anthropic's AWS account to that policy.